**Q: I planned one helper that sends `input.text` to the keyboard for every keyboard action Claude requests. Good idea?**

No, because `text` means two different things in `computer_toolset_20260801`, Claude's computer use toolset.

For `type`, it is a literal string. Enter those characters wherever the keyboard focus is.

For `key` and `hold_key`, it is the name of a key or a combination joined with `+`, such as `"Return"`, `"ctrl+s"` or `"alt+Tab"`. `key` presses it, and `hold_key` keeps it down for the given duration.

Take `{"text": "Return"}`. Sent to `type`, it produces a six-letter word. Sent to `key`, it presses the Return key. Branch on the member name before interpreting the field.